"I never got an invitation," writes a new hire to Hannah at the help desk, giving his address with a capital first letter. Hannah's current tool downloads every organization invitation and compares addresses as exact strings, so a difference in capitalization makes it report nothing.

The Claude API can do the lookup for her. On the List Invites endpoint, `GET /v1/organizations/invites`, the `email` query parameter filters by the address the invite was sent to. Matching is normalized and case-insensitive, the same way the `email` filter of the Users list works, so her capitalization problem goes away:

```bash
curl "https://api.anthropic.com/v1/organizations/invites?email=User@example.com" \
    -H 'anthropic-version: 2026-10-21' \
    -H "Authorization: Bearer $ANTHROPIC_API_KEY"
```

An invite sent to `user@example.com` matches this request, and Hannah can read its `status` field to answer him.